**Avoiding a single fixed model or toolchain**

A platform engineer at a games studio has been asked to automate development with agents. His team already has tools and environments that it likes, and he does not want to be held to one model or one way of running agents.

Warp's Claude Marketplace listing describes it as "an open platform for building and running cloud software factories", meaning setups in which specialized agents automate engineering workflows. According to Warp, teams customize that infrastructure in three ways. They define factories as code. They use any model or any agent harness, which is the software that runs an agent. They connect their existing tools and environments. For this engineer, the first point means the factory's definition is written as code, and the other two mean he chooses the model and harness and keeps the tools his team already uses.